**Claude API schema complexity limits, before and after Claude Sonnet 5.6**

The Claude API's schema complexity limits include a cap on how many strict tools, meaning tools that use strict tool use, one request can carry. The cap depends on the model. Claude Sonnet 5.5 stops at 20 strict tools per request, and Claude Sonnet 5.6 allows 256. The increase is part of the higher schema complexity limits that come with Claude Sonnet 5.6.